# How to lay out a DCF sheet in the order the dcf-model skill prescribes

Anthropic's dcf-model skill (in the anthropics/financial-services repository on GitHub) gives Claude a fixed sequence for building a discounted cash flow model, so that cell references stay correct.

1. **Write every header and label.** This includes the Bear, Base and Bull assumption blocks. Each block needs a merged title row such as "BEAR CASE ASSUMPTIONS", a row of projection years (FY2025E, FY2026E, etc.) and rows of assumption values. Do not skip the year row, since users need it to tell which value applies to which year.
2. **Add all section dividers and blank rows.** Row positions are now locked.
3. **Confirm where the scenario blocks sit and set up the consolidation columns**, whose INDEX formulas pull values from the selected scenario. The skill wants this done before any free cash flow formula is written.
4. **Write the formulas.** The free cash flow pattern looks like this:

```csv
Item,Formula,Reference
D&A,=E29*$E$21,$E$21 = consolidation column for D&A %
CapEx,=E29*$E$22,$E$22 = consolidation column for CapEx %
Δ NWC,=(E29-D29)*$E$23,$E$23 = consolidation column for NWC %
Unlevered FCF,=E57+E58-E60-E62,E57=NOPAT E58=D&A E60=CapEx E62=Δ NWC
```

Depreciation and amortization and capital expenditure scale with revenue, the change in net working capital scales with the change in revenue, and unlevered FCF equals NOPAT (net operating profit after tax) plus D&A, less CapEx, less Δ NWC.

5. **Test each formula right after creating it.**

The skill likens this order to construction: pour the foundation, then build the walls. Inserting headers after formulas exist breaks the formulas.

Any hardcoded value entered along the way, such as historical revenue or shares outstanding, needs a cell comment in the format "Source: [System/Document], [Date], [Reference], [URL if applicable]".